**Forum thread: `ArgumentError` from the Ruby SDK with Claude Opus 4.5**

**Question.** I generate long study guides with Claude Opus 4.5 and extended thinking, where Claude thinks against a token budget. These settings raise `ArgumentError` in Ruby, and I'm not streaming. Is my limit too high for the model?

```json
{
  "model": "claude-opus-4-5-20251101",
  "max_tokens": 60000,
  "thinking": {"type": "enabled", "budget_tokens": 40000}
}
```

**Accepted answer.** The model isn't the one objecting. Claude Opus 4.5 allows up to 64K output tokens, so 60,000 fits. The refusal comes from the Ruby SDK, which rejects a non-streaming request once `max_tokens` passes 21,333. The Claude API has no such rule, and the check doesn't apply when you stream. Python users meet the same check as `ValueError`, and TypeScript users meet it as `AnthropicError`.

**Second answer.** Streaming gets you past the SDK check, but look at your budget as well. Thinking makes responses take longer, and beyond roughly 32,000 tokens of thinking a request can run into timeouts and connection limits. If Claude uses most of that 40,000, batch processing is the recommended route.

**Follow-up from the asker.** Could batches also give me longer guides?

**Reply.** Not on this model. Extended output, the beta that raises the maximum in batches, is unavailable for Claude Opus 4.5 and Claude Haiku 4.5. Both stop at 64K, while the other thinking models reach 128K. Remember too that `max_tokens` counts thinking and text together, so 40,000 tokens of thinking would leave 20,000 of your 60,000 for the guide itself.